"Unavailable" and "limited" describe two different groups of features for an application that leaves tool calls running on the Claude Messages API. The limited group is server-side fallback, the `thread` field, programmatic tool calling, the MCP connector and server tools, and each has restrictions to check before building. The unavailable group has two members, batch processing and compaction on demand. The feature that both groups are measured against is async tools, supported on Claude Opus 4.8 and newer models.